An engineer wiring Claude Haiku 4.5 into Amazon Bedrock's Converse or InvokeModel API needs documentation for the endpoint behind those APIs, `bedrock-runtime`. Models on that endpoint are named with Bedrock-style IDs, which look different from Claude API IDs. Anthropic covers this integration in the "build with Claude" part of the Claude Platform documentation, at an address ending in `claude-on-amazon-bedrock-legacy`. The full URL is https://platform.claude.com/docs/en/build-with-claude/claude-on-amazon-bedrock-legacy.